**Q: simple-chatapp from the Claude Agent SDK demos: separate terminals for server and UI, or one command?**

One command runs both. With Node.js 18+ installed and the `ANTHROPIC_API_KEY` environment variable set, install the Simple Chat App's dependencies:

```bash
npm install
```

Then start it:

```bash
npm run dev
```

`npm run dev` launches the backend and the frontend together, so you don't need a second terminal or a second start command. The Express + WebSocket backend comes up on http://localhost:3001, and the Vite + React frontend comes up on http://localhost:5173. Open http://localhost:5173 in your browser once they are running.